The single-agent-loop skill, which comes with Anthropic's single agent loop kit and helps move a multi-agent system toward one agent loop, is not tied to a framework. It reads whatever orchestration code is in the repo where it runs. The notes it makes along the way are kept in a folder named `single-loop/` inside the user's repo.